**Choosing the label to show for an MCP resource**

A user interface listing resources from a Model Context Protocol (MCP) server needs a label that ordinary users can read without knowing the domain's jargon. Under the 2026-07-28 schema, that human-readable label lives in the optional `title` field of the `Resource` object. Because servers may omit it, the display fallback should be the required identifier meant for programmatic or logical use, which is the `name` field. For example, a file with the title "Project Documentation" is shown under that text, and without a title it would be shown as "README.md".